**Looking up eligibility for EFS on a cloud platform**

To find out which of your customers must be eligible for Enterprise Frontier Safeguards (EFS) when a non-promptable offering runs on a cloud platform, begin with the requirements for each kind of offering. A non-promptable offering is one where your product reliably limits Claude's instructions, its output, or both. The cloud platform category is separate from EFS on Claude Platform itself, and despite the similar name it includes Claude Platform on AWS.